The `investigation-summary` skill in Anthropic's `employment-legal` plugin (claude-for-legal repository) relies on a second skill to do its job of summarizing a privileged investigation memo for a given audience. It tells Claude to load the `internal-investigation` reference skill before doing substantive work and to run that skill's Mode 5, labeled Audience summary. The detailed audience-stripping rules and the summary templates are kept in `internal-investigation`.